Devon handles IT for a small architecture firm, and a colleague has asked to add a hosting plugin to Claude. Since it appears on claude.com, the colleague assumes Anthropic has checked that its tools work. Devon wants to know whether that is true.

The Claude marketplace page for the plugin, Ample Computer, says otherwise. Below the list of tools it carries this warning: "Only use plugins from developers you trust. Anthropic does not control which tools developers make available and cannot verify that they will work as intended or that they won't change."

So being listed does not mean Anthropic has verified the tools, and the set Devon sees today, which includes `ample_deploy` and `ample_app_delete`, could change. His decision rests on whether he trusts the plugin's developer.